task-profile is a skill in AI Adoption, a plugin listed in the Claude marketplace. It works from the same Claude Code and Cowork sessions that the plugin's other skill, token-doctor, analyzes for spend. From those sessions, task-profile mines a structured task profile that records what the user does with AI, how often, and how successfully.